Putting a block in place or lifting one through the beta Connectors API uses the same permission as approving or denying a member's connector request. On an Enterprise Admin API key, that scope is `write:connector_requests`. It doesn't cover read endpoints, so viewing the blocks and requests, the organization's connectors, and what each custom role permits on them is done with another scope, such as `read:connectors`.